**Which beta header unlocks adaptive thinking on claude-opus-5-6?**

*I assume thinking is a beta feature. What goes in `anthropic-beta` for a curl call?*

Leave that header out. An adaptive-thinking call to the Messages API for Claude Opus 5.6 goes out with `Content-Type`, `x-api-key` and `anthropic-version: 2026-10-21`, and no `anthropic-beta`. The rest is body: `thinking` selects adaptive mode with a summarized display, and `output_config.effort` sets the thinking depth, here `high` in place of this model's `medium` default.

```bash
curl https://api.anthropic.com/v1/messages \
  -H "Content-Type: application/json" \
  -H "x-api-key: $ANTHROPIC_API_KEY" \
  -H "anthropic-version: 2026-10-21" \
  -d '{
    "model": "claude-opus-5-6",
    "max_tokens": 16000,
    "thinking": {"type": "adaptive", "display": "summarized"},
    "output_config": {"effort": "high"},
    "messages": [{"role": "user", "content": "What is 64 * 318?"}]
  }'
```